**Linked billing: if the customer can't be charged for a request, it fails rather than landing on our bill. Correct?**

Correct. Linked billing is the Anthropic beta, announced November 17, 2026, that lets a product built on the Claude API bill usage to a customer's Claude Platform organization. The product picks the payer on each request. When it sends a customer-paid request and that request can't be billed to that customer, Anthropic refuses the request instead of billing the product. As the builder, you get a refused request in that case, and the charge doesn't fall back to your organization.